**What a Skill teaches Claude**

A Skill on the Claude Platform is a folder of instructions, scripts, and resources that teaches Claude how a team does something. Typical subjects are a status report format, a review checklist, or release notes. Claude reads the Skill, follows the procedure it describes, and produces output in the team's shape. The rule for choosing one is short: reach for a Skill when how the task is done matters as much as what gets done.